**Q: If the main agent gets a diagnosis back from a subagent called as a tool, how does it know the diagnosis is right? Did the support-desk run handle that?**

Only partly. Step 4 of the process in anthropics/single-agent-loop-kit, the step for calling a subagent as a tool, says to let the main agent check the conclusion against data it can read cheaply. The support-desk as-tool run of 2026-10-09 skipped this. Its router, the agent that routes every request and writes the final reply, has no data tools. All it can do is check the conclusion from `diagnostics` against the `evidence` list in the result. Giving the router `lookup_error_code` would have been a second change, and the person had asked for a single change in that session.